**Continuing a partial Fable 5 response without server-side fallback**

An application that manages fallback itself has partial text in hand after Claude Fable 5 is blocked mid-stream. Pasting that text into the history as a finished assistant turn is the wrong way to resume. The right way is to send it to Opus 4.8 as an assistant prefill, so the answer picks up at the point of the block. Opus 4.8 requests do not normally permit this; the permission comes from the `fallback_has_prefill_claim` grant in the blocked response's `stop_details`.